**Lab Exercise: Confirm the Check, Then Filter the Findings**

*Goal:* produce a clean list of preserved-thinking causes for a Claude API integration on Claude Mythos 5.2. Under preserved thinking, the API recomputes the conversation record behind each `thinking` block's `signature` and requires a match.

**Part 1. Prove the check is live.** From your project directory, with `SKILL_DIR` pointing at the Claude API skill's base directory, run:

```bash
python3 "$SKILL_DIR/shared/preserved-thinking-migration/drop_block_probe.py" --self-test
echo "exit code: $?"
```

The self-test sends three requests. A non-zero code means the check is not running.

**Part 2. Strike out non-edits.** A log review of a sample harness lists these events: (a) a retry after a timeout, (b) a user rewinding two turns, (c) a restored checkpoint, (d) the latest message edited and resubmitted, (e) server-side context editing, (f) a switch to another model, (g) today's date rendered into the system prompt, (h) rolling truncation.

Events (a) through (f) are Tier 0 and stay out of the report, as would a regenerate, a branch or server-side threshold compaction. The model switch is governed by its own separate check and is not a prefix edit.

**Part 3. Tier the remainder.** The scale runs from Tier 0 Fine through Tier 1 Accidental, Tier 2 Fixable and Tier 3 Recurring to Tier 4 Stop. Item (g) is Tier 1 and item (h) is Tier 3.

**Part 4. Plan.** Tiers 0-2 are one-time matters, so remove (g) and it is finished. Tiers 3-4 cost something in every conversation that reaches them, so measure (h) before deciding how to handle it.